**Credentials and calls for creating or listing service accounts**

An Admin API key cannot create or list an organization's service accounts in the Claude API. Those tasks call for an OAuth access token scoped to `org:admin`, supplied by a workload identity federation rule or by this command:

```
ant auth login --scope org:admin
```

With that token, `GET /v1/organizations/service_accounts` lists the accounts (List Service Accounts), and `POST /v1/organizations/service_accounts` makes a new one (Create Service Account).